**Adding what only you know**

Omar is a finance analyst at a fitness company, and he wants next year's revenue forecast drafted from the spreadsheets on his drive. He knows something the raw numbers don't explain: revenue jumped partway through last year because the company opened new gyms.

A Claude Cowork prompt should carry this kind of nuance, since it comes from the user's expertise and Claude might not see it in the files. Omar adds one sentence: "I want to see base, best, and worst case scenarios that also account for the 3 new locations we opened in Q3 last year."

That sentence does two jobs. It directs Claude toward the type of output he wants, three scenarios in place of a single projection. It also supplies the insight about the new locations, which Claude needs to get the forecast right.